Opting a whole dev container out of Claude Code telemetry and error reporting takes one variable, `CLAUDE_CODE_DISABLE_NONESSENTIAL_TRAFFIC`. It comes at a cost, because Remote Control and any other feature that needs feature-flag fetching stops being usable once the variable disables feature-flag evaluation. Blocking auto-updates after install takes another variable, `DISABLE_AUTOUPDATER`. To reach all Claude Code sessions in the container, both belong in the `containerEnv` object of `devcontainer.json`:

```json
"containerEnv": {
  "CLAUDE_CODE_DISABLE_NONESSENTIAL_TRAFFIC": "1",
  "DISABLE_AUTOUPDATER": "1"
}
```